Proposal & eSign Proposals, the Claude marketplace plugin from Automations.app, is made up of six components. They are contracts-and-client-documents, creative-and-digital-proposals, esign-proposals-and-documents, events-and-field-services-proposals, marketing-proposals and pricing-and-proposal-options. The plugin's listing names each one under the heading "What's included", with a one-line description of the work it handles.